**Exercise: reading three tool-use events from a Claude Managed Agents session**

A session has two tools. The first uses `permission_policy: { type: 'auto' }`, where the server evaluates each call. The second uses `{ type: 'always_ask' }`. The client sees the events below. Decide what it should do with each one before reading the solutions.

| Event | Tool's policy | `evaluated_permission` | Other detail |
|---|---|---|---|
| A | `auto` | `'ask'` | none |
| B | `auto` | `'deny'` | `reason_code` is `'indeterminate'` |
| C | `always_ask` | `'ask'` | `event.evaluation` has a `type` that the client has never seen |

**Solution A.** Send a `user.tool_confirmation`. The server reached no determination, so the call evaluated to `ask` and is waiting for the client to allow or deny it.

**Solution B.** Send nothing. The word `'indeterminate'` resembles case A, but this call was denied by the server. For denials under `auto`, `evaluation.evaluated_permission.reason_code` holds either `'high_risk'` or `'indeterminate'`, and neither kind enters the confirmation flow. The agent receives an error tool result, the session does not pause, and a confirmation for this event would fail with a 400.

**Solution C.** Confirm it as usual and log the evaluation unchanged. A client has to tolerate a `type` or `reason_code` that it doesn't recognize: known values get their own branches and unknown ones pass through.

**The shared rule.** A and B have the same policy and need opposite handling, while A and C have different policies and need the same handling. The policy column therefore cannot drive the handler, and `evaluated_permission === 'ask'` can. Log `event.evaluation` (`type` plus `reason_code`) as the audit record for the events the client handles.